**Q: We run our stack on a cloud provider. My understanding is that the Claude 5.6 models are offered through cloud platforms as well as Anthropic's own products. True?**

Yes. Anthropic's changelog announcement says that Claude Opus 5.6 and Claude Sonnet 5.6 are both available on AWS, Google Cloud, and Microsoft Foundry. All three platforms are listed for both models. This is in addition to Anthropic's own channels: the Claude apps and Claude Code on paid plans, the Claude apps on the Free plan for Sonnet 5.6, and the Claude Platform, where the model IDs are `claude-opus-5-6` and `claude-sonnet-5-6`.